# Decision path: from a Slack channel ID to the Claude Tag settings in effect

You hold Slack's ID for a channel and want to know how Claude is configured there. The path below uses the Claude Tag API, which is in beta and limited to Claude Enterprise organizations, with the Python SDK.

**Does a lookup by Slack ID return an `slch_` ID?** If so, skip to the read. The `slch_` ID is the Claude Tag API's own identifier for the channel.

**No result, and your organization uses a Slack Enterprise Grid?** Repeat the lookup with the Grid's ID.

**Still nothing?** Read the channel's workspace with inherited values. A channel that is not set up stores no settings and follows its workspace.

**The read.** Pass the `slch_` ID first and the flag as a keyword argument:

```python
import anthropic

client = anthropic.Anthropic()

channel = client.beta.organization.claude_tag.slack_channels.retrieve(
    "slch_011CZkZmRt4vNq8sHbYw2KdX",
    include_inherited=True,
)

print(channel.settings.instructions)
```

**Do you need the value or its origin?** The response has both. Look in `settings` for what applies. Look in `sources` to learn whether each value came from the channel, the workspace, your organization-wide Slack defaults in claude.ai, or the built-in value.

**Is the question about connectors or repositories?** The channel read will not answer it. Such access can come from Bundles, which are named sets of access, and no endpoint lists the Bundles of one channel or workspace. List each Bundle's targets (its attachments) instead, and keep in mind that targets don't show all of Claude's access.